The GitKraken plugin is an entry in the Claude plugin marketplace that connects Claude to a user's real Git and project management context. That context covers four kinds of data: commits, branches, pull requests and issues. The connection is not limited to a single project. It extends across every repository the user works in, so Claude can draw on material from any of those repositories when it responds.